Server-side compaction on the Claude API is stateless: its results are returned in the API response and round-tripped through it, with the client appending the response to its messages for the next request. Threshold compaction (beta), which summarizes older context at a token threshold, is eligible for zero data retention (ZDR). Restrictions apply to Covered Models.